**Q: Porting our PHP code from `bedrock-runtime` to `bedrock-mantle`. Can I rename the class and leave the `::fromEnvironment()` call as it is?**

Rewrite the construction line too, because the Anthropic PHP SDK builds its two Amazon Bedrock clients in different ways. The class you're leaving, `Anthropic\Bedrock\Client` (for `bedrock-runtime`, the `InvokeModel` API), comes from a static constructor, either `::fromEnvironment()` or `::withCredentials()`. The class you're moving to, `Anthropic\Bedrock\MantleClient`, is instantiated directly with `new`, and the AWS region goes in as the named argument `awsRegion`:

```php
use Anthropic\Bedrock\MantleClient;

// $region holds your AWS region
$client = new MantleClient(awsRegion: $region);
```